# Lab exercise: build, tune, and port a small agent with Claude Sonnet 5.6

**Aim.** Practice the four `/claude-api` prompts that let Claude help you build with Claude Sonnet 5.6, and learn where thinking depth is controlled.

**Part 1: pick a fitting task.** Claude Sonnet 5.6 targets well-scoped coding, agent, and enterprise work, with comparative latency rated Fast. Choose from its typical uses: bug fixes, targeted code generation, data analysis, content creation, visual understanding, or agentic tool use.

**Part 2: scaffold.**

```text
/claude-api build a small app that uses claude-sonnet-5-6
```

**Part 3: find the thinking control.** Thinking on Claude Sonnet 5.6 is adaptive, meaning the model chooses how much to think, and it is always on. Locate where the app sets effort, the parameter that steers that choice. If nothing sets it, the Claude API applies `medium`. Write down what an unset effort means elsewhere: `medium` on Claude Opus 5.6 and Claude Haiku 5.5, and `high` on Claude Fable 5.2. Models published with no default effort lack the parameter altogether.

**Part 4: port something older.** Open a project written for an earlier model and run these prompts one at a time:

```text
/claude-api list what breaks moving to claude-sonnet-5-6. Don’t edit code.
/claude-api migrate this project to claude-sonnet-5-6
/claude-api update this project’s prompts for claude-sonnet-5-6. Only fix behavior that I confirm.
```

The first asks for a report with no edits, the second moves the code, and the third limits prompt fixes to behavior you confirm.

**Discussion question.** The older project may set `budget_tokens`. Which mode is that, and what takes over its role? It is extended thinking, the manual mode on earlier models, and on Claude Sonnet 5.6 effort controls depth.